**Three Android meeting apps in the Zoom plugin for Claude**

The Zoom plugin is a partner-built Claude plugin for planning, building and debugging Zoom integrations, kept in the anthropics/knowledge-work-plugins repository on GitHub. Its Meeting SDK skill covers putting Zoom meetings inside another app, and the Android part of that skill includes a file, `high-level-scenarios.md`, that sketches three kinds of app: a field-service meeting embed, a branded healthcare consult, and a training/coaching session app.

Two of these three sketches include collecting data alongside the meeting itself, and they collect different things.

The field-service meeting embed is an app for technicians. It shows the meeting in the default UI, meaning the interface that the SDK supplies rather than one the developer designs. To enter a meeting, the app uses attendee join tokens that come from the backend. On top of the meeting, it adds device telemetry and service-quality diagnostics.

The training/coaching session app is built around breakout room flows and in-meeting chat flows. Its data comes from lifecycle events, which it tracks for two purposes: attendance and session analytics.

The contrast lies in what is being observed. In the technician app the added measurements concern the device and the quality of service, while in the coaching app they concern who attended and how the session went.